"Can we delete this lifecycle thing?" asks a junior developer cleaning up Terraform for a custom-cabinet quoting assistant. The block sits on the account that CI deploys as:

```hcl
resource "anthropic_service_account" "ci" {
  name        = "cabinet-ci"
  description = "Deploys the quoting agents from CI."

  lifecycle {
    create_before_destroy = true
  }
}
```

It should stay. With the Anthropic Terraform provider, changing a service account's `name` replaces the account. The Claude API won't archive the old account as long as a federation rule, the resource that lets workflows act as the account, still targets it. Setting `create_before_destroy = true` is there for that case: the replacement account is created ahead of the old one's removal.